Marisol runs a small translation agency and starts each day scrolling her inbox just to learn how much is waiting. She wants one overview at 9am. The email-agent demo in Anthropic's claude-agent-sdk-demos repository has an example for this among its listeners, which are TypeScript scripts that export a `config` and a `handler` and run when an event occurs. The file `agent/custom_scripts/listeners/daily-summary.ts` shows a summary of unread emails every morning at 9am. It reacts to the clock rather than to a message, so its event is `scheduled_time`. No `Email` arrives, and the handler receives a timestamp object together with a `ListenerContext`, the object whose methods, such as `notify`, carry out actions.

```typescript
import type { ListenerConfig, ListenerContext } from "../types";

export const config: ListenerConfig = {
  id: "daily_summary",
  name: "Daily Email Summary",
  description: "Shows a summary of unread emails every morning at 9am",
  enabled: true,
  event: "scheduled_time"
};

export async function handler(
  data: { timestamp: Date },
  context: ListenerContext
): Promise<void> {
  // fetch unread mail, build the summary, call context.notify
}
```